`/v1/organizations/webhooks` is the Admin API path for managing organization webhook endpoints, a beta feature of the Claude API. Each endpoint is a URL that Anthropic sends events to when something happens at the level of your organization, for example when an encryption key stops working. For some event types, you can also manage endpoints in the Claude Console instead of calling the Admin API.